An intern has outlined the big blocks of a company valuation workbook and is now unsure about the smaller divisions. Growth rates sit directly above margin assumptions, and the scenario table has no edge at all.

The dcf-model skill in Anthropic's financial-services repository, which guides Claude in building discounted cash flow (DCF) models in Excel, sets two lighter line weights for these cases. Medium borders of 1pt go between sub-sections: Company Details versus Historical Performance, and Growth Assumptions versus EBIT Margin versus FCF Parameters (EBIT is earnings before interest and taxes, and FCF is free cash flow).

Thin borders of 0.5pt go around data tables. The skill names two kinds: the scenario assumption tables (Bear | Base | Bull | Selected) and the historical versus projected financials matrix. Individual cells inside those tables stay unbordered, which keeps them clean and scannable.